**The two-minute threshold for tests**

About two minutes is the point past which a test command calls for action when a team is getting its codebase ready for agents. A team should time the command, and when it runs longer than that, look for a quicker subset covering the area that is about to change. The figure is approximate. It comes from "The path to an AI-native SDLC," the December 2026 Anthropic article on getting started with an AI-enabled software development lifecycle.